A board treasurer at a watershed conservation charity is reviewing a request to buy Claude for twelve staff members. He worries that a discounted charity edition would mean weaker models, and he wants to know how many seats he must commit to.

Claude for nonprofits is sold on two plans, Team and Enterprise, at nonprofit pricing. Neither plan cuts back on models: each gives access to the same models as Anthropic's standard Team and Enterprise plans. For teams under 150, the minimum purchase is 2 seats, which twelve staff members easily clear.

Current prices are listed on the nonprofit solutions page. If the treasurer chooses Team, the charity verifies its status through a short form from Goodstack, Anthropic's verification partner. If he prefers Enterprise, he contacts Anthropic's sales team for pricing.